# Code review: logging MCP tool activity

A pull request adds logging to a Python SDK app built on the MCP connector, the beta Claude Messages API feature for calling tools on remote Model Context Protocol (MCP) servers. The app sends `betas=["mcp-client-2026-09-15"]`, and `response` comes from `client.beta.messages.create`.

```python
for block in response.content:
    if block.type == "mcp_tool_use":
        print(block.name)
    elif block.type == "mcp_tool_result":
        for part in block.content:
            print(part.text)

kept = [b for b in response.content if b.type != "mcp_tool_listing"]
```

**Comment 1: the call log is thin.** An `mcp_tool_use` block offers more than `name`. Log `server_name` to show which server handled the call, `input` for the arguments object, and `id`, which looks like `mcptoolu_014Q35RayjACSWkSj4X2yov1`.

**Comment 2: results are not tied to calls.** Each `mcp_tool_result` has a `tool_use_id` equal to the `id` of its call. Use it to pair the two, and record the boolean `is_error` as well.

**Comment 3: `part.text` assumes text only.** A result's `content` array holds `text` blocks, plus `image` blocks when the request gets images from tools. Today's header, `mcp-client-2026-09-15`, supports pinned tool lists without images, and `mcp-client-2025-11-20` supports neither. Moving to `mcp-client-2026-11-21` brings both, apart from images the API leaves out, so test the type now:

```python
for part in block.content:
    if part.type == "text":
        print(block.tool_use_id, block.is_error, part.text)
```

**Comment 4: do not build history from `kept`.** The `mcp_tool_listing` block is the API's record of a server's tools. For the next turn, return the assistant message exactly as received and keep the same beta header. That is what lets the API reuse the recorded list instead of going back to the server.